**Severity Compared with Seriousness in the Clinical-Trial-Protocol Skill**

The clinical-trial-protocol skill in Anthropic's healthcare plugin (anthropics/healthcare) has Claude describe every adverse event (AE) along separate dimensions when it drafts a protocol. It starts from the ICH-GCP definition: an AE is any untoward medical occurrence in a participant administered a pharmaceutical product or medical device, whether or not related to treatment. That includes unfavorable signs, symptoms or disease temporally associated with use of the intervention, and the worsening of a pre-existing condition counts.

*Severity* is a grade, assigned with CTCAE v5.0 (Common Terminology Criteria for Adverse Events). ADL below means activities of daily living.

| Grade | Label | Description |
|---|---|---|
| 1 | Mild | Asymptomatic or mild; no intervention |
| 2 | Moderate | Minimal intervention indicated; limiting instrumental ADL |
| 3 | Severe | Medically significant; hospitalization or disabling; limiting self-care ADL |
| 4 | Life-threatening | Urgent intervention indicated |
| 5 | Death | Death related to the AE |

*Seriousness* is a regulatory status. A serious adverse event (SAE) is defined per 21 CFR 312.32 for drugs or 21 CFR 812.3(s) for devices, and any one of six criteria is enough:

1. Death
2. Life-threatening
3. Hospitalization, new or prolonged
4. Persistent or significant disability
5. Congenital anomaly or birth defect
6. An important medical event requiring intervention

Three situations are excluded from SAE status: planned protocol hospitalizations, elective procedures and social admissions.

The skill marks the difference as important and writes it as "Severity (Grade) ≠ Seriousness (SAE)." Its illustration is a Grade 1 reaction that requires hospitalization. The grade is the lowest on the CTCAE scale, yet the event meets the hospitalization criterion and is therefore an SAE.